Factory, the autonomous software engineering platform powered by Claude, is available to buy through the Claude Marketplace. An organization that has an existing Anthropic commitment can apply that commitment to the purchase. The Factory listing offers a "Request to buy" option, and it invites organizations to contact the team to find the right path for their situation.